**Q: Building a search-and-analyze agent with the Claude API. I wrote `"type": "web_search"` and `"type": "code_execution"`. Is that how the entries look?**

Not quite. Those short strings belong in the `name` field, while `type` holds a longer string that ends in a date. For a research agent, where web search finds sources and code execution runs Python over the results, declare the tools like this:

```json
{
  "tools": [
    { "type": "web_search_20260209", "name": "web_search" },
    { "type": "code_execution_20260521", "name": "code_execution" }
  ]
}
```

So web search is type `web_search_20260209` with name `web_search`, and code execution is type `code_execution_20260521` with name `code_execution`. The snippet covers only the `tools` array, so you still need the rest of your request around it.